**Q: Suppose I paste an idea into an issue thread or mention it on a call with Anthropic about Claude for Legal. Have I "submitted" it? Can I opt out?**

Both channels can count as submitting. Under the Claude for Legal Individual Contributor License Agreement v2.2, "submitted" covers any electronic, verbal, or written communication sent to Anthropic, PBC or its representatives. Listed examples include electronic mailing lists, source code control systems, and issue tracking systems managed by, or on behalf of, Anthropic for discussing and improving the Work (the products Anthropic owns or manages), and the list is not exhaustive. There is an exclusion you can use: communication that you conspicuously mark, or otherwise designate in writing, as "Not a Contribution" falls outside the definition.